**New tunnel and the Create tunnel dialog box**

**New tunnel** on the **MCP tunnels** page of the Claude Console opens the **Create tunnel** dialog box. A name is required there, and it identifies the tunnel in the list, on the detail page, and in the agent MCP server picker. Clicking **Create tunnel** provisions the tunnel and opens its detail page. The domain is assigned automatically in the form `abcd1234.tunnel.anthropic.com`. MCP tunnels are in research preview on Claude Platform.